**No wrapper classes needed: slow Claude tools from Ruby**

Developers arriving from Java or C# may look for a dedicated class or enum before deferring a tool result in Ruby. The Claude Ruby SDK expresses async tools on the Messages API with literals. An early answer to a minutes-long call carries the string `"running"` in `status`, and the tool Claude uses to pause is a three-key hash of type `wait_20261101`. The client below retries 10 times.

```ruby
Anthropic::Client.new(max_retries: 10)

# entry in tools
{type: "wait_20261101", name: "wait", max_wait_seconds: 600}

# field of the first tool_result
status: "running"
```